**Stop typing the same request every morning**

Rosa has a phone alarm that reminds her to ask Claude Code for a summary of failing tests each day. A scheduled task removes the alarm. It is a prompt that runs automatically, such as on a recurring interval or once at a set time.

Claude Code has three kinds, which differ in where they run:

- A **cloud scheduled task** runs as a cloud session.
- A **Desktop scheduled task** runs on your machine through the Desktop app.
- A **session-scoped scheduled task** runs inside an open session, for example with `/loop`.

If Rosa wants the summary produced on her own laptop, the Desktop kind fits. If she wants it produced in a cloud sandbox, she chooses the cloud kind. For repeated checks during an afternoon of debugging in a session she already has open, `/loop` is the fit.